**Tool use alongside PDF support**

Tool use is one of the Claude API features that can be combined with PDF support. With the two together, Claude extracts specific information from a document and uses it as tool inputs. The PDF is sent in a `document` content block, and the details Claude pulls from it become the values passed to a tool. All active Claude models, such as `claude-opus-5-6`, support PDF processing.